Moving to the cloud doesn't apply to every scheduled task in Claude Cowork. Claude Desktop can move tasks saved on a computer to the cloud, but some tasks stay where they are. Examples include tasks that run more than once an hour and tasks that use a project saved on the person's computer.